How does a lone Docker Compose host keep taking requests while its Claude Enterprise MCP tunnel is reconfigured? It briefly runs two Compose projects from one directory, and the original is shut down only after its replacement is up. This is called applying a change with no gap. It depends on four things: staying below the tunnel client limit, the services listed in `docker-compose.yaml`, the settings that file avoids, and MCP servers that stay off the original project's Docker network. An install that misses even one recreates its containers and accepts a gap.